`/plugin install` with both a plugin name and a marketplace name installs the plugin right away in a Claude Code terminal session, with no confirmation step. The plugin goes in at user scope, which makes it available to you in every project on the machine. Picking the plugin from the command's suggestion list has the same effect. This behavior requires Claude Code v2.1.339 or later.

```text
/plugin install commit-commands@claude-plugins-official
```